Forty lines of custom Python handle the output at a car-parts store: fetch a file, split it, parse each piece, sort the good from the bad. Claude writes compatibility notes for the store's catalog in large asynchronous runs, and this parser is the part that keeps breaking.

The Python SDK's support for the Message Batches API replaces it. Iterating over `client.messages.batches.results(batch_id)` streams the results in memory-efficient chunks and hands them over one by one. Each item exposes `result.custom_id`, the identifier given to the request at submission, and `result.result.type`, the outcome to branch on.

```python
import anthropic

client = anthropic.Anthropic()
batch_id = "msgbatch_01HkcTjaV5uDC8jWR4ZsDV8d"

for result in client.messages.batches.results(batch_id):
    match result.result.type:
        case "succeeded":
            print(f"Success! {result.custom_id}")
        case "errored":
            print(f"Error {result.custom_id}")
        case "expired":
            print(f"Request expired {result.custom_id}")
```

The fourth possible type, `canceled`, can get its own case.